A logistics company runs a route optimization service that streams responses from the Claude API through an internal proxy. Simple requests finish fine. Complicated ones, where Claude spends a long time thinking before it writes its answer, are cut off with a timeout partway through the stream.

The fix belongs in the company's client or proxy, and there are two options. The first is to reset the timer on every event that arrives in the stream. A timer that restarts only on visible answer text ignores the other events and can run out while Claude is still reasoning. The second option is to raise the timeout so that it allows for the thinking time.

The developer should find out whether the client or the proxy owns the timer that fires, then apply one of these two changes there.